Four values describe a Microsoft Entra tenant to Anthropic when Azure managed identities will present v2.0 tokens to the Claude API: a name, the tenant's v2.0 issuer URL, discovery mode for `jwks`, and a 24-hour maximum JWT lifetime. That long lifetime is needed for managed identity tokens, at the price of a leaked token remaining usable in an exchange for longer.

```json
{"name": "azure-prod-tenant", "issuer_url": "https://login.microsoftonline.com/<TENANT_ID>/v2.0", "jwks": {"type": "discovery"}, "max_jwt_lifetime_seconds": 86400}
```

Replace `<TENANT_ID>` with your Entra tenant ID. Together these fields form the federation issuer record in Workload Identity Federation.